**Q: Is there a concrete file layout I can copy for an always-on agent's memory? I learn better from examples than from categories.**

Anthropic's "Building always-on agents" guide shows one example setup, organized as a directory of files:

```
instructions.md   loaded at the start of every run
index.md          loaded at the start of every run
reported.md       loaded at the start of every run
notes/            read when needed
progress/         read when needed
```

A run is one period of work in which the agent receives an event, completes its task, and saves what happened. The three files `instructions.md`, `index.md`, and `reported.md` enter context every time, while the `notes/` and `progress/` folders are opened only when needed. The agent writes to memory during the run.